Before his web agency adds anything to Claude, operations lead Kwame writes down exactly what the addition contains. A designer has asked to connect the service that hosts several client sites, and Kwame wants the full inventory.

The Wix connector's page in the Claude marketplace lists 12 tools:

- `WixREADME`
- `SearchWixWDSDocumentation`
- `SearchWixRESTDocumentation`
- `SearchWixSDKDocumentation`
- `SearchBuildAppsDocumentation`
- `SearchWixHeadlessDocumentation`
- `ReadFullDocsArticle`
- `ReadFullDocsMethodSchema`
- `CallWixSiteAPI`
- `ListWixSites`
- `ManageWixSite`
- `SupportAndFeedback`

Going by their names, Kwame can sort them into groups. Five search Wix documentation, two read full docs, and three deal with sites: `CallWixSiteAPI`, `ListWixSites` and `ManageWixSite`. The remaining two are `WixREADME` and `SupportAndFeedback`. The tools appear by name under the "Tools" heading of the Wix listing, on the same page as the "Add to Claude" option.